# Worked example: mapping requirements to Claude Platform features

A developer is planning a research agent on the Claude API using Claude Opus 5.6. She writes down four requirements and matches each to a feature.

**"It must query our search service."** This is tool use. She needs to describe the search tool with the tool definition schema, pick among the `tool_choice` options, and write the code that handles tool results.

**"Some calls should be asynchronous."** Claude Platform supports async tools. Their documentation covers making tool calls async, the async tool loop, handling output safely, managing calls, use with other features, and errors. She adds those topics to her reading list.

**"It should think through hard questions."** She starts with adaptive thinking, whose usage examples feature Claude Opus 5.6, the model she chose. It is documented apart from extended thinking, so she follows the adaptive thinking setup instructions. Adaptive thinking works with effort levels. The effort parameter trades cost against quality, so she plans to compare levels on her own sample questions.

**"It should spread its work sensibly over a long job."** Task budgets fit: the model is shown a budget and paces itself accordingly. Two conditions apply, a beta header and a supported model. She has not yet confirmed that Claude Opus 5.6 is supported, so she marks that as an open item, along with what the budget counts and what happens once it is spent.

| Requirement | Feature |
| --- | --- |
| Call a service | Tool use |
| Asynchronous calls | Async tools |
| Thinking with effort levels | Adaptive thinking |
| Self-pacing | Task budgets (beta header, supported models) |